**If connector permissions get enabled for us, will people in our existing custom roles suddenly lose their connectors? And do new roles start the same way?**

Existing access doesn't change. When connector permissions are enabled in a Claude Enterprise organization, each existing custom role is seeded with the "All connectors" grant at "Always allow," and you narrow access from there.

New roles start differently. A newly created custom role defaults to "Needs approval" on every connector, which means members get an approval prompt without an "Always allow" option. The create-role flow steps through the Connectors tab, so you see that default before saving. In both cases, role grants can't go past the organization-wide tool policy.